**Q: We operate a gateway that resells Claude API access to other businesses. Do user profiles apply to us, or only to app builders?**

They apply to you too. Gateways and resellers use Claude user profiles, the opaque IDs that let Anthropic separate one end customer's traffic from another's. In your case the end customer is each company that purchases API access from you, so create one profile per buying company. On each of those profiles, set the `access_type` field to `passthrough`. Store the profile ID that Anthropic returns and send it with every request you make for that company, so that any restriction for misuse can land on that company's profile instead of your whole organization.